# Briefing: what a local test of the Zoom Team Chat sample bot shows

**Subject.** The chatbot setup example in the Zoom plugin's team-chat skill, found under `partner-built/zoom-plugin` in the GitHub repository anthropics/knowledge-work-plugins, builds an Express server that replies to commands in Zoom Team Chat.

**Server.** The entry file `server.js` starts with `require('dotenv').config()` and registers two middleware functions, `express.json()` and `express.urlencoded({ extended: true })`. A request to `GET /` returns a status message, Zoom's events go to `app.post('/webhook', handleWebhook)`, and the app listens on `process.env.PORT || 4000`.

**Local access.** The guide uses ngrok to expose the server. The sequence is `npm install -g ngrok`, then `node server.js`, then `ngrok http 4000` in a new terminal, after which the developer copies the HTTPS URL, for example `https://abc123.ngrok.io`.

**Commands.** A simple router compares the user's text, held in `cmd`, without regard to case by calling `cmd.toLowerCase().includes(...)`. Four outcomes are possible:

- Text containing `help` returns the list of available commands.
- Text containing `ping` returns "Pong! 🏓".
- Text containing `demo` sends buttons through `sendMessageWithButtons`.
- Anything else is repeated back, with a prompt to type "help".

**Buttons.** A button is defined by three fields, `text`, `value` and `style`:

```javascript
{ text: 'Cancel', value: 'cancel', style: 'Danger' }
```

The demo message gives Option A the `Primary` style, Option B the `Default` style and Cancel the `Danger` style. When a user clicks one, the click handler receives that button's `value` as `actionItem.value`, so clicking Cancel delivers `cancel` and the bot answers '❌ Cancelled'.